**Q: New to Claude Platform. What is "effort"?**

Effort is a setting on Claude Platform that, in Anthropic's words, tells Claude "how hard to work." At low effort, Claude generally reaches its conclusions faster. At high effort, it deliberates, verifies and explores alternatives before it answers. Anthropic's article "Reducing cost and improving performance with Claude Platform" lists calibrating effort to the task as one of three fixes that can cut costs without giving up performance, together with maximizing the prompt cache hit rate and removing prompting anti-patterns when upgrading to frontier Claude models. How cost trades against performance across effort levels can vary, even on a single model.